A hobbyist game developer likes the idea of letting his AI assistant keep track of work, but he has two questions. Where will the records actually live, and will his platformer's tasks get mixed up with those of his puzzle game?

With Saga — Project Tracker for AI Agents, a plugin in the Claude marketplace, the data is stored in a SQLite file with this name:

```
.tracker.db
```

The file is self-contained, and there is one per project. His platformer therefore has its own `.tracker.db` and the puzzle game has another, which matches the plugin's description of itself as scoped per project. On the effort involved, the listing for Saga claims "zero setup" for this SQLite storage. That file is the database in which the assistant tracks epics, tasks, subtasks, notes and decisions from one session to the next.